**`members_limit`**

`members_limit` is the update type that records a change to an organization's members limit setting. The Compliance API lists it inside the `updates` array of a `claude_organization_settings_updated` activity returned by `GET /v1/compliance/activities`. Its `current_value` is the setting immediately after the change, and its `previous_value` is the setting immediately before. Each is an optional number and can be null.

```json
{ "type": "members_limit", "current_value": 200, "previous_value": 150 }
```